Someone who asks "we want to start doing X — does the policy need updating" or "does our policy cover this" is asking whether a privacy policy keeps up with practice. Shorter requests such as "policy sweep" and "run the policy monitor" point the same way, as does any wish to find mismatches between the published policy and the team's real conduct. Within the privacy-legal plugin of anthropics/claude-for-legal, the skill intended for all of these requests is policy-monitor.